**Stopping counts from drifting in a chain summary**

Counts most often drift from the step that produced them when a chain of skills gets summarised, according to the Claude for Manufacturing plugin. Its remedy ties each number to a query run in the current session and lists the query beside the result, so the prose quotes the figure instead of retyping it. The numbers concerned are the asset's maintenance records, those with usable notes, the downtime events and the downtime minutes. This is the required figures block of the breakdown-to-next-report skill, which follows `../../shared/computed-figures.md`.